**A student's follow-up and months of journal entries**

When a student asks "why does this matter for everything else we've covered?", a study app that defined the term on-device can pass the question to Claude. Likewise, finding threads across months of entries can go to Claude in a journaling app that creates its daily prompts on-device. Anthropic used both cases on June 8, 2026 to illustrate the handoff from Apple's on-device models enabled by its Swift package for Apple's Foundation Models framework.